`lam_vm_edr_extension_install_completed` and `lam_vm_edr_extension_install_failed` are the EDR install events of Claude Desktop. They apply to organizations that run an EDR (endpoint detection and response) sensor inside Claude's virtual machine. Each time that virtual machine starts, Claude Desktop reports the result of the sensor install to the organization's OpenTelemetry collector. The records arrive on the `claude-desktop` stream.